**Can I stop low-value jobs from eating our Priority Tier capacity on the Claude Messages API?**

Yes. The `service_tier` request parameter controls which service tiers a request may use, and it accepts two values:

- `"auto"`, the default, uses Priority Tier capacity if available and falls back to your other capacity if not.
- `"standard_only"` uses only standard tier capacity.

Send the low-value jobs with `"standard_only"`, as in this Python SDK call:

```python
client = anthropic.Anthropic()

message = client.messages.create(
    model="claude-opus-4-8",
    max_tokens=1024,
    messages=[{"role": "user", "content": "Hello, Claude!"}],
    service_tier="standard_only",
)
```

Omitting the parameter means `"auto"`, which spends committed capacity. Service tiers are legacy, and Priority Tier requires an existing commitment, which can no longer be bought.